# Glossary for web fetch on the Claude Messages API

**Web fetch tool.** A server tool that retrieves the full content of webpages and PDF documents. The API performs the fetch during the request.

**Tool definition.** The object placed in a request's `tools` array. For `web_fetch_20250910` it has `type`, `name` and six optional fields: `max_uses`, `allowed_domains`, `blocked_domains`, `url_sources`, `citations` and `max_content_tokens`. The two domain fields cannot appear together. `max_content_tokens` is a maximum content length in tokens, such as `100000`.

**Dynamic filtering.** A feature of `web_fetch_20260209` and later versions in which Claude writes and runs code over fetched content before that content is loaded into context. It exists because entire pages and PDFs consume tokens quickly. Typical uses are extracting sections of long documents, processing structured data from webpages, filtering PDFs, and reducing token costs on large documents. It works with Claude 4.6 and later models and Claude Mythos Preview, and not on Microsoft Foundry deployments hosted on Azure.

**Turn.** The unit that `max_uses` limits. One turn can cover several requests: a request continues the turn when it resumes after `pause_turn`, or when its final message consists only of `tool_result` blocks. Fetches made in earlier requests of the turn count toward the limit, apart from those run from code execution through dynamic filtering.

**Resumption token.** The means of resuming a turn with Resumable Messages, which are in beta. With one, `max_uses` is enforced for each request, so the turn as a whole can go past it.

**URL sources.** The places a fetchable URL may come from. URLs in client-side tool results qualify unless the definition excludes them. This setting stops Claude from fetching URLs found only there:

```json
"url_sources": {
  "client_tool_results": { "type": "none" }
}
```